**Source types in a Claude Tag channel's `sources` object**

`sources`, returned when a Slack channel is read with `include_inherited` from the Claude Tag API (beta, Claude Enterprise only), separates a channel's own values from inherited ones. Its types are:

- `slack_channel`, with `slack_channel_id`: set on the channel.
- `slack_workspace`, with `slack_workspace_id`: set on the workspace.
- `slack_default`: from your Slack defaults, the organization-wide values in claude.ai.
- `default`: the built-in value, because no level sets one.

```json
"enabled": {
  "type": "slack_workspace",
  "slack_workspace_id": "slws_011CZkZnWa7xPc3uJfZe5LgT"
}
```